**The agent object returned by List Agents**

An agent object in the sample response of List Agents (`GET /v1/agents`, Claude API Managed Agents beta) has `type` set to `"agent"` and an `id` beginning with `agent_`. Its other fields are `name`, `description`, `system`, `model`, `tools`, `skills`, `mcp_servers`, `metadata`, `multiagent`, `execution_identity`, `version`, `created_at`, `updated_at` and `archived_at`. An excerpt:

```json
{
  "id": "agent_011CZkYpogX7uDKUyvBTophP",
  "type": "agent",
  "name": "My First Agent",
  "description": "A general-purpose starter agent.",
  "multiagent": null,
  "version": 1,
  "archived_at": null
}
```